**Steadier time to first token in growing conversations**

Keeping time to first token lower and more even while a Claude conversation gets longer is a latency goal, and avoiding the re-upload of old turns is one way to reach it on the Messages API. The tool for that is the message thread, a beta feature in which the server holds the conversation for a short time and each follow-up request stays small. It is the wrong tool for cutting cost or gaining rate-limit headroom, since a thread changes neither pricing nor rate limits.